**I've spent ages tuning the permission rules and hooks in my repo's `.claude/settings.json`. In my Claude Code project, the cloud threads ask for approval anyway and the hooks never fire. How do I get them working?**

Cloud threads in Claude Code Projects (public beta) don't apply the permission rules in a repository's `.claude/settings.json`, and they don't run its hooks.

For permissions you have two options: approve tool calls inside the thread, or run the thread as a Remote Control session, where Claude runs it on your machine. For hooks, the way to use them is to run the thread as a Remote Control session. The repository's `CLAUDE.md` instructions do still load when a cloud thread starts.